**Q: My agent hands work to subagents, and I'd love for my interface to show what they're writing as it arrives. Does the TypeScript Agent SDK have a switch for that?**

It does: the `forwardSubagentText` option. Version 0.2.119 of the Claude Agent SDK for TypeScript added it to stream subagent text deltas to SDK consumers. A delta is an incremental piece of text, so your application receives a subagent's text piece by piece and can render it progressively.

The option needs version 0.2.119 or later of the TypeScript SDK, so upgrade first if your project is pinned to an earlier release.